**A refusal that spends no code and revokes no refresh token**

Some token endpoint errors in the Claude Platform OAuth beta consume the authorization code, but one states that neither the code nor a refresh token is affected when the token or PAR (pushed authorization request) endpoint sends it. It means that the OAuth app isn't set up for this request. The revocation endpoint can give the same refusal, and there the step to take is reaching Anthropic support or your account team. The error is `unauthorized_client`.